**My Slack channel setup call to the Claude Tag API errored out. Safe to mark the channel as "not set up" in my database?**

Not from the failure alone. A Set Up Slack Channel request in the Claude Tag API (beta, Claude Enterprise only) can fail and still leave the channel set up. How much you learn depends on the status:

- **`409`:** When the request might have set the channel up, the response carries the error code `slack_channel_set_up_settings_conflict`.
- **`503`:** A setup request gets no error code, and the response doesn't say whether anything was stored. The channel might already be set up.

So treat the state as uncertain in both cases. After the `503`, resend the unchanged request with exponential backoff and a limited number of retries.